Tasting notes at a craft brewery are drafted by Claude, and the developer needs each response in two other shapes. One copy goes to a JSON archive, and another goes to a Python function that works with dictionary keys. So far he copies fields across one at a time.

A message returned by the Anthropic Python SDK is a Pydantic model, a typed Python object, and it comes with a helper for each need. `to_json()` serializes the model, which fits the archive. `to_dict()` gives a plain Python dict, which fits the function.

```python
message = client.messages.create(
    model="claude-opus-5-6",
    max_tokens=1024,
    messages=[{"role": "user", "content": "Write tasting notes for a smoked porter."}],
)
print(message.to_json())
print(message.to_dict())
```

These two calls replace the field-by-field copying.